The Claude Team plan for scientists accepts applications from principal investigators (PIs) or equivalent at accredited universities and nonprofit research institutes. Their work must be in the natural sciences, mathematics, computer science, engineering, or related fields. Eligibility as PI is verified at sign-up. Once verified, the PI can add group members, including postdocs, graduate students, and researchers.